A tenth-grade English teacher has students who fall behind on a dense essay, and no diagnostic results explain why. She wonders whether the adapted materials should go back to basic word-reading practice.

For grades 6–8 and 9–12 without formative data, the ELA reference of Anthropic's `k12-lesson-differentiation` skill points elsewhere. Its default below-level profile for these grades is gaps in vocabulary and background knowledge, and it names academic Tier 2 and Tier 3 vocabulary as the most common bottleneck. Those vocabulary tiers are a separate thing from the lesson's below / at / above tiers. Claude is told to scaffold semantics and syntax first, that is, meaning and sentence structure, because decoding is likely sufficient for word recognition. The same default applies to a middle school class in grades 6–8.